A video-subtitling service runs self-hosted Claude Managed Agents on Kubernetes and is restoring a database backup. Sessions created since the backup hold finished subtitle files in `/workspace` that the restore would lose, so the engineer wants them saved.

The first job is matching sandboxes to sessions and creation times. The environment's namespace goes after `-n`:

```bash
kubectl -n cma get sandboxclaims -o 'custom-columns=NAME:.metadata.name,SESSION:.metadata.labels.anthropic\.com/session-id,SANDBOX:.status.sandbox.name,CREATED:.metadata.creationTimestamp'
```

On Google Kubernetes Engine (GKE), `sandboxes` replaces `sandboxclaims`. The `SESSION` column comes from the `anthropic.com/session-id` label.

Next, the engineer sets `$SANDBOX` to the value in the `SANDBOX` column (the `NAME` column on GKE) and streams the directory out of the `worker` container:

```bash
SANDBOX=<sandbox-name>
kubectl -n cma exec "$SANDBOX" -c worker -- tar -C /workspace -cf - . > "$SANDBOX.tar"
```

Each session gets its own archive, and `tar -tf` confirms the contents.